**Q: Firewall admin here. Which hosts do I open for Claude Desktop's local GitHub connector? I assume an Anthropic domain relays the GitHub traffic.**

Nothing is relayed: no egress to any Anthropic host is needed for GitHub data. In Claude Desktop on third-party inference, the built-in server and the sign-in flow call GitHub from the device. In addition to the base egress hosts, allow outbound HTTPS to the hosts for your kind of GitHub:

- **github.com:** `github.com` for OAuth device-flow sign-in and `api.github.com` for GitHub API calls.
- **GitHub Enterprise Server:** the instance's own host instead.
- **GitHub Enterprise Cloud tenant on `ghe.com`:** `<tenant>.ghe.com` and `api.<tenant>.ghe.com` instead.